To tell which Claude apps gateway sign-in limit developers have hit, on v2.1.274 or later, look at where the message shows up. Too many sign-in starts trip `rate_limits.device_authorization`, and Claude Code displays `The gateway is limiting sign-in attempts right now`. Too many code submissions trip `rate_limits.device_verify`, and the verification page served by the gateway reads `Too many attempts came from your network`. Operators can find the setting that needs changing in the gateway's log, on the `sign-in refused` line written for either case.